# Browser, terminal, or telemetry: routes into a Managed Agents session

Where you are working usually decides how you reach a Claude Managed Agents (beta) session.

**You are in a browser and need to locate the session.** Start from the Sessions page of the Claude Console, `platform.claude.com/sessions`. It covers the whole workspace and shows status, agent, token usage, cost, creator, and creation time for each session. Selecting one opens the session viewer, the no-code tool for inspecting what an agent did. Access is restricted to Developers and Admins.

**You are at a shell prompt.** The `ant` CLI has a command for this:

```
ant beta:sessions connect
```

It can open the same Console viewer, or it can follow the session in your terminal.

**You already have an event ID.** Add `?event={event_id}` to the end of the session URL, and the viewer opens at that event.

**You need an event's exact payload.** Select it in the Events tab of the viewer's Inspector panel to see its JSON. That tab holds the raw events of the current thread in the order the server sent them. If you also want a message's event deltas, have the page open while the message streams, because the Deltas view exists only for those messages.

**You want consumption figures rather than behavior.** Read the `usage` totals on the session object (`Usage` in C# and Go).

**Your team watches its own observability platform.** Set up OpenTelemetry tracing, which makes the session's turns, model requests, and tool uses visible there.